A software vendor's engineer is designing onboarding for an AI product that uses Zoom, and her draft has a step that creates a unique server address for every new customer. The "APIs vs MCP Routing" guide in the partner-built Zoom plugin, part of Anthropic's knowledge-work-plugins repository, warns against building on that idea. It concerns Zoom MCP, the route that lets AI agents choose Zoom tools according to context.

The guide states: "Endpoint model is shared by instance/cluster; do not assume per-customer dedicated endpoint generation." An endpoint here is the address at which a client reaches the MCP server. Because the model is shared at the instance or cluster level, her design should not depend on each customer receiving a dedicated endpoint. She would rework the onboarding step around a shared endpoint model. The guide also describes access to Zoom-hosted MCP as OAuth-scoped and governed.